To have the Claude API deliver an organization's spans to an OpenTelemetry collector, you create a telemetry destination. You supply the collector's address in `endpoint_url` and the workspace coverage in `workspaces`, both of which are required. A name (`display_name`), delivery headers (`headers`) and trace settings (`traces`) are optional extras, and sending `anthropic-version` as a header is optional as well. The call that does this is `POST /v1/organizations/telemetry_destinations`.

```
POST /v1/organizations/telemetry_destinations

{
  "endpoint_url": "https://gateway.example.com",
  "workspaces": { "type": "all" },
  "display_name": "Main collector",
  "traces": { "enabled": true }
}
```